During code review for a fleet dispatch assistant, a teammate flags a logging line because the attribute name starts with an underscore. By Python convention that suggests internals, and he proposes removing it:

```python
from anthropic import Anthropic

client = Anthropic()
message = client.messages.create(
    max_tokens=1024,
    messages=[{"role": "user", "content": "Summarize today's routes."}],
    model="claude-opus-5-6",
)
print(message._request_id)
```

The line can stay. In the Anthropic Python SDK, `_request_id` is public despite its `_` prefix. It carries the value of the `request-id` response header, which developers include when they report a Claude API request to Anthropic.

The reviewer's instinct holds for the rest of the package. Other properties, methods, and modules whose names begin with `_` are private unless they are documented otherwise, so he still has reason to flag those in the dispatch code.